Effort calibration is the part of `/claude-api migrate` that recommends a starting value for the `output_config.effort` request setting. The recommendation depends on the model that the code is moving to. With Claude Opus 5 as the target, for example, the suggested value is `high`, which is that model's default. The `migrate` subcommand belongs to the `claude-api` Agent Skill and updates a codebase for a newer Claude model.